A technology lead at a small advisory firm has been asked how an AI tool would look up a client's alternative investments, and she wants to read the actual instructions before answering. They are public. Claude for Financial Advisors is a plugin from Anthropic, published in the GitHub repository anthropics/claude-for-financial-advisors, and its skills are plain instructions written in Markdown and JSON. The file she needs is `providers/cais/ask-caisey.md`, titled "Asking CAISey". It sets the rules for a read of CAIS, meaning one in which Claude asks CAISey, CAIS's assistant, about a client's alternative investments or about a fund. The questions go through CAISey's `ask_caisey` tool. The repository's README calls the project a reference implementation that is not actively maintained or monitored and is provided as is, without warranty.